**We sign in to Claude Code through a Claude apps gateway. What happens when the settings fetch fails?**

Gateway clients fetch their settings from the gateway and always wait for that fetch at startup, whether or not `forceRemoteSettingsRefresh` (the fail-closed startup setting) is on. A failure goes one of two ways.

If the gateway returns `401` to an attended interactive launch and the setting is off, the gateway has ended that sign-in. Claude Code prints `Cloud gateway session expired — run /login to reconnect.` and opens the session signed out of the gateway until the user runs `/login`.

For any other fetch failure, or any other kind of launch apart from a `claude auth` subcommand, the client exits with an error.